`client.beta().deployment_runs()` is the beta accessor in the Anthropic Rust SDK for reading runs of Managed Agents deployments. It hangs directly off `client.beta()` and is separate from `deployments()`. Its `retrieve` method calls `GET /v1/deployment_runs/{deployment_run_id}` and returns a `BetaManagedAgentsDeploymentRun`. Its `list` method calls `GET /v1/deployment_runs` and returns `Page<BetaManagedAgentsDeploymentRun>`.

```rust
// retrieve_params: DeploymentRunRetrieveParams
client.beta().deployment_runs().retrieve(retrieve_params).await
// list_params: DeploymentRunListParams
client.beta().deployment_runs().list(list_params).await
```